**Q: I clicked "Allow this action" in Claude in Chrome and a moment later it asked me again on the same site. I assumed one approval covered the whole visit. Did it not register?**

It registered. "Allow this action" grants permission for a single action only, so Claude in Chrome asks again before its next action on that site. You'll see this option on the **New permissions required** prompt, which appears on websites where Claude needs approval for every action.

The repeated prompts are what make it the safest option when using the extension: you get to review and approve each of Claude's actions. The alternative, "Always allow actions on this site," removes most of the asking but should be kept for sites you completely trust.